"Directory not found" keeps turning up in a shift-scheduling product's logs. The uploaded bundle includes a template file, and its instructions point to a path that the developer built from the upload's identifier: `/skills/skill_01AbCdEfGhIjKlMnOpQrStUv/`.

The bundle is a custom Agent Skill on the Claude API. When a Messages API request lists Skills in its `container`, their files are copied into the code execution container, the isolated environment where Skills run, at `/skills/{skill-name}/`. The directory takes the Skill's name, not its `skill_01...` ID.

For a custom Skill, that name is the `name` field in the YAML frontmatter of `SKILL.md`. If the field reads `shift-planner`, the template sits under `/skills/shift-planner/`. For an Anthropic pre-built Skill the same pattern applies, so the PowerPoint Skill's files are at `/skills/pptx/`. The `skill_01...` ID still belongs in the request, as the custom Skill's `skill_id`.